Claude's built-in import flow brings memory over from another AI provider in three steps. First, you export your memory from your current AI service by giving it a prompt. Second, you open the import flow in Claude. Third, you paste the exported text and import it. The flow is available on Free, Pro, Max, Ultra, Team, and Enterprise plans on the web and Claude Desktop, and it is experimental, so Claude may not always incorporate imported memories.